**`nft flush set inet claude_runner direct_api`**

This command empties the `direct_api` set, the list of addresses that a Claude Code self-hosted runner may reach on TCP 443 without going through the self-hosted Agent Proxy (public beta). Run it on the runner's Linux VM to close direct Anthropic API access:

```bash
sudo nft flush set inet claude_runner direct_api
```

If you earlier added an `elements` line to the set in `/etc/claude-runner-egress.nft`, remove that line as well.